**`anthropic-beta` header in Claude Code**

`anthropic-beta` is a Claude Code request header listing the capability values for a request, separated by commas. An LLM gateway should forward it verbatim. Allowlisting individual values is the wrong approach, since the set changes as Claude Code releases ship. The header has an additional job when the developer authenticates with a claude.ai login: it then includes an OAuth capability that the upstream requires, and requests from which it is stripped fail with `401`.